Launched from the project root, a quilting shop's pattern-description script cannot find its reference swatch. Launched from the script's own folder, it works. The script is an ESM TypeScript file that reads the image before sending it to the Claude API.

The choice of technique depends on what the path is relative to. A bare relative path resolves against the current working directory, the folder that the command was started in:

```typescript
fs.readFileSync("./sample.png");
```

The swatch is stored next to the script, so its path should start from the script's directory, derived from `import.meta.url`:

```typescript
const here = path.dirname(fileURLToPath(import.meta.url));
const imageData = fs.readFileSync(path.join(here, "sample.png")).toString("base64");
```

This version finds the swatch from any launch folder. `__dirname` is no shortcut here: ES modules leave it undefined, and using it throws `ReferenceError: __dirname is not defined` at runtime.